Marketing managers at a cosmetics brand type guidance for Claude into a web form, often pasting long voice guidelines with stray blank lines at both ends. The front-end developer wants a live character counter and a sensible cap on the model field next to it.

The form writes to the Claude Tag API (beta, Claude Enterprise organizations only), where two settings have length limits:

- `instructions` accepts text of at most 8,192 characters, measured after leading and trailing white space is trimmed.
- `model` accepts at most 128 characters.

The counter should therefore trim the text first and compare the result with 8,192, because the padding at the start and end doesn't count. The model value must also be a model ID or model line that the organization can use with Claude Tag. Checking early helps, since one refused value means that the API stores no setting in that request.